Someone whose company details are already saved by a claude-for-legal plugin does not answer the company questions again when setting up litigation-legal. Claude is told to show a single line restating the user's name, practice setting, company, industry and jurisdictions, and the user either confirms it or says "update" to change it. A confirmation moves setup directly to questions specific to the plugin. The details come from `~/.claude/plugins/config/claude-for-legal/company-profile.md`, which litigation-legal's `/cold-start-interview` skill checks for and reads when present.